Old parish-record sites are full of links that are not ordinary web pages. A genealogy research helper's browser code only opens `http` and `https` addresses, and when Claude asks for anything else the code throws an exception that ends the session.

The browser use tool (`browser_toolset_20260801`) runs every call in the application's own browser, so the refusal is the application's to report. It goes back as a normal error result that states the rule:

```json
{
  "type": "tool_result",
  "tool_use_id": "toolu_01LeUTyqkhRxBFq1QTG3pkwN",
  "toolset_name": "browser",
  "is_error": true,
  "content": "Error: Navigation refused. Only http and https URLs are allowed."
}
```

Here `content` is a plain string; there is no need to wrap the message in an array of blocks. The `tool_use_id` matches the refused call, `toolset_name` is echoed as `browser`, and no `browser_state` block is attached, since the Claude API rejects one on an error result.